`BetaManagedAgentsTextBlockTypeText` appears thirty times in a Go program that triages elevator fault reports with Claude Managed Agents, and Go SDK v2 recognizes none of them. The developer is tempted to define a local constant of the same name so that the code compiles.

Deleting is the right fix. Go SDK v2, which uses API version `2026-10-21`, removed one-value enum types such as `BetaManagedAgentsTextBlockType` along with their constants. A required field with a single possible value marshals as that value when the request struct leaves it out:

```go
anthropic.BetaManagedAgentsTextBlockParam{
	Text: "Hello Claude!",
}
```

The JSON sent for this beta struct is the same as in v1. On the reading side, a response field of this kind is compared with its string value:

```go
switch event.Type {
case "agent.message":
}
```